**Do I need `order=desc` to get a top-10, and can I rank groups the same way?**

*Experienced with the analytics API, just checking defaults.*

For a metric, descending is already the default. On the Claude API's List User Activity endpoint (`GET /v1/organizations/analytics/users`, Claude Enterprise plan, `read:analytics` scope), `order` takes `asc` or `desc`. It defaults to `asc` for the endpoint's sort column and to `desc` when `order_by` names a metric, which gives a top-N ranking:

```
GET /v1/organizations/analytics/users?date=2026-02-10&order_by=chat_metrics.message_count&limit=10
```

`order` applies to `order_by`, or to the default sort field, `email_address`, when `order_by` is omitted. Ranking groups this way isn't possible: if the request also has `group_by[]`, sending `order_by`, or `order` without `order_by`, returns 400.